For a binary file such as `document.pdf` attached to a project, the Claude Compliance API endpoint List project attachments reports seven fields. The display name is in `filename`, an identifier such as `claude_file_abcd` is in `id`, and the RFC 3339 creation timestamp is in `created_at`. The fields `md5`, `mime_type` and `size_bytes` give the hash, MIME type and size. The `type` field is `"project_file"`. The object with this shape is called `ProjectFile`.